# Questions about moving people between Claude for Government organizations

Routing rules in Claude for Government place each person in one of the tenant's organizations, and changing them can move someone.

**What does a moved person lose?**
Their active sessions end, and they give up the seat and role they held in the old organization. They enter the new one as a User, or in the role its group mappings assign, and are reseated according to its available seats.

**What survives a move?**
The account is kept. Admin API keys the person created are not revoked by the move. Desktop chat history is untouched, since the Claude desktop app keeps conversations on each person's own device.

**Can lowering a rule move people?**
Yes. An identity provider group sign-in rule appears as **Anyone with IdP group**. Moving it lower or removing it can move people already in its organization at their next sign-in.

**Will a provisioning rule place a tenant's first administrator?**
No. Provisioning rules, which match directory groups synced through SCIM, do not place an account that is in no organization. The first administrator and any administrator added by email address begin that way, with access to the admin portal but not to Claude.

**How is that administrator placed, and can it move others?**
Add a sign-in rule for their email domain, have them sign out and back in, and then remove the rule. Contacting Anthropic to place them is the alternative. The rule covers everyone on the domain who signs in while it exists: a person without an account gets one in the rule's organization, and a member of another organization whom the directory doesn't manage moves there. Neither result is undone by removing the rule.